A declared quality probe is a deliberate run of an expensive configuration, needed because the model × effort walk for Claude never fires the costly corner of its grid and would leave the quality ceiling unmeasured. In the replay of a measured ordinary-workload migration, the frontier-tier cell the real program had run fills this role. The walk itself reaches the eventual winner in just two cells, both at low effort, and then tests the next tier down, which the real program never tried.